Before his team retires one of its identity providers, Darnell wants to see every federation rule in the Claude organization that points to it. His current script downloads all the rules and throws away the unrelated ones in a loop.

The Claude API can do that filtering for him. `GET /v1/organizations/federation_rules`, the List Federation Rules endpoint in the beta organization API, takes an optional string query parameter named `issuer_id`. When it is set, the results contain only the rules that reference that federation issuer.

```bash
curl "https://api.anthropic.com/v1/organizations/federation_rules?issuer_id=$ISSUER_ID" \
    -H 'anthropic-version: 2026-10-21' \
    -H "Authorization: Bearer $ORG_ADMIN_TOKEN"
```

Archived rules stay hidden unless Darnell also passes `include_archived=true`. The bearer token must be an OAuth access token with the `org:admin` scope, as Admin API keys are not accepted here.